**Prerequisite steps before SSO setup for Claude or Claude Console**

Prerequisite steps come before single sign-on (SSO) setup in a Claude or Claude Console organization, and any that are necessary should be completed first. Merging organizations is one example: a Team or Enterprise organization invites another organization to join its parent organization, the entity that stores shared SSO settings. Testing, communication and planning also belong at this early stage, before domain verification and SSO are enabled.